**Q: Is `mode` needed on every MCP `elicitation/create` request, or only URL ones?**

Every one, under Model Context Protocol proposal SEP-1036 (created 2025-07-22, status Final). The proposal lists this as a breaking change: all `elicitation/create` requests must include a `mode` parameter whose value is `"form"` or `"url"`. Form mode collects data in band through the client, while URL mode sends the user to a URL in the browser. A URL mode request looks like this:

```json
{
  "jsonrpc": "2.0",
  "id": 3,
  "method": "elicitation/create",
  "params": {
    "mode": "url",
    "elicitationId": "550e8400-e29b-41d4-a716-446655440000",
    "url": "https://github.com/login/oauth/authorize?client_id=abc123&state=xyz789&scope=repo",
    "message": "Please authorize access to your GitHub repositories to continue."
  }
}
```

Protocol changes made after finalization aren't reflected in SEP-1036, and the current MCP specification is authoritative.